**Worked example: a surface-finish requirement that cannot be found**

The `ncr-writeup` skill in Anthropic's Claude for Manufacturing plugin illustrates what Claude should do when a nonconformance report (NCR) concerns surface finish on a feature and no requirement turns up.

A valid requirement must be stated, measurable, and locatable in a document. Roughly in order of likelihood, it comes from a customer drawing (M365 document library; page, view or datum, and the feature), an internal specification (M365 controlled documents; section number), a standard clause (the plant's certified standards, captured in `## Plant context`; a clause number like AS9100 8.5.1), or a customer purchase-order requirement (the ERP or PO document; the flowed-down line).

When the search comes up empty, Claude never invents a value. It sets `requirement_not_locatable: true`, leaves `requirement_cited` null, and flags the NCR as blocking. Citing the plugin's shared file `absent-is-not-zero.md`, the skill reasons that a plausible tolerance nobody can trace will be believed and then defended to a customer, which is worse than an admitted gap.

Claude then states what it searched, so nobody repeats the effort:

> "I could not locate a requirement for surface finish on this feature. I searched the 4471-B drawing package (Rev B and Rev C), the internal spec QS-114, and the Example Aerospace flow-down on PO-4471. The drawing calls surface finish on two other features but not this one. Either it is uncontrolled here, or the requirement lives somewhere I cannot see. This NCR is blocked until someone confirms which."

The skill counts this as a normal outcome, not a failed run. It has declined to record a nonconformance against nothing and returned a specific, answerable question.